A backend engineer wants to sit in on the Model Context Protocol (MCP) Governance Working Group, but her calendar is tight. She needs to know how much time it takes, how to see the topics in advance, and what happens if the usual host is late.

The group holds one regular meeting, the Working Session: monthly, 60 minutes, used for doc work, member coordination and scheduled deliberation. To preview the topics, she checks the `#governance-wg` Discord channel, where Leads publish an agenda at least 48 hours ahead when items are known. If no items are known, an agenda may not appear, but the session is not cancelled for that reason.

A late host doesn't block anything. Meeting invites are created from a project account, so any attendee, including her, can start and record the session.